**Skills and file uploads in Claude for M365 on third-party platforms**

Skills work in the Claude Office add-ins when they connect through a third-party platform (Amazon Bedrock, Google Cloud Vertex AI, Microsoft Foundry or an LLM gateway). Three kinds are supported: built-in skills, skills that the admin provides, and skills that users upload. File uploads work on these platforms too, with one limit: uploaded files aren't available to code execution. Members of an organization that manages the add-in from the Enterprise Admin Console get the same behavior.